Sometimes the conversation you want logged can't be reached through a connector to the tool that holds it. Claude Cowork can still produce a decision log entry from a copy: export the email chain, for instance as a PDF, or paste the thread into a .txt file. Put that file in the working folder Claude has access to in the Claude desktop app, which in the thread-to-decision workflow is the Decisions/ folder.